A crystallographer sees that software confidently joined an antibody to its target and asks whether the predicted arrangement matches the one solved in the lab. In Binder Gauntlet's PD-L1 back-test, in Anthropic's life-sciences repository, that was not checked. On the back-tests page, "recognised" means only that a confident interface was output by the structure predictors, measured as ipSAE, the screen's interface confidence score. The authors did not compare the predicted avelumab, BMS-936559 or DBL2_02 complexes with their deposited structures, PDB 5GRJ, 5GGT and 7XAD respectively. The page names the missing step: a DockQ calculation would say whether the confident poses are the right ones. The crystallographer could answer her question by making that comparison against those three entries.